`<project>-ws-<session-id>` is the name pattern that self-hosted Claude Managed Agents uses on Docker Compose for the volume behind a session's `/workspace`. It joins the project name, the marker `ws`, and the session ID with hyphens. An operator uses this name to mount the volume read-only and copy files out of it. Kubernetes deployments follow another pattern, `workspace-<sandbox-name>`, so this one holds for Docker Compose only.